**How do I take a service account out of one of our workspaces through the Claude API?**

Call the Remove Workspace From Service Account endpoint. It is an HTTP DELETE whose path names the service account first and the workspace second:

```
DELETE /v1/organizations/service_accounts/{service_account_id}/workspaces/{workspace_id}
```

That request removes the service account from the workspace you name. Authenticate with an OAuth access token that has the `org:admin` scope, since Admin API keys are not accepted here. Two cases behave differently from an ordinary removal. An archived workspace makes the call return 400, and the implicit membership in the default workspace stays in place even though the call returns 200.